**Q: I'm a wealth advisor, pretty new to AI tools. Is there a version of Claude for my kind of practice, and what does it hook up to?**

Anthropic has Claude for Financial Advisors. It connects to four types of systems: custodian, portfolio, planning, and CRM (customer relationship management) systems. A plugin covers five advisor workflows, which are onboarding, meeting prep, portfolio reviews, proposals, and compliance reviews. That plugin has review steps and an audit trail built in, so both come as part of the plugin rather than being something you add to those workflows yourself.